**Total beginner here. How does my Ruby program notice that Claude declined to answer? Should I search the reply text for "I can't help"?**

Check the message's `stop_reason` instead of the text. In the Anthropic Ruby SDK, a refused Claude API response has `message.stop_reason` equal to the Symbol `:refusal`, so compare against `:refusal` with the leading colon.

A refused response also includes `stop_details`, a structured object describing the refusal. The documented pattern confirms that `stop_details` is present before reading anything from it, in the same condition:

```ruby
if message.stop_reason == :refusal && message.stop_details
  puts "Category: #{message.stop_details.category}"
  puts "Explanation: #{message.stop_details.explanation}"
end
```

The first half of the condition identifies the refusal, and the second half keeps the body from calling `.category` or `.explanation` when there are no details to read.